**Comparing token-doctor and task-profile**

The AI Adoption plugin, listed in the Claude marketplace, contains two skills that work with a user's Claude history. They draw on the same material, the user's Claude Code and Cowork sessions, and differ in what they extract from it. The comparison below follows the plugin's own description.

| | token-doctor | task-profile |
|---|---|---|
| Material | Claude Code and Cowork sessions | The same sessions |
| Question | Where does the spend go? | What does the user do with AI? |
| What it covers | Length distribution, marathon share, sub-agent fan-out, model mix, cache rebuilds, per-project health | The tasks done with AI, how often, and how successfully |
| Output | A doctor-style terminal report | A structured task profile |

The token-doctor skill is diagnostic and oriented toward spend. Some of its measures concern sessions and how they run, such as length distribution and sub-agent fan-out. Model mix concerns which models are used, and per-project health looks at the history by project.

The task-profile skill is oriented toward the work itself. It mines the sessions and organizes what it finds into a profile with three dimensions: the kind of work the user does with AI, the frequency of that work, and its success.